**How do I get the number of days each person used Claude Tag in Slack last month?**

Read `claude_tag_metrics.active_day_count` from List User Activity (`GET /v1/organizations/analytics/users`), available on Claude Enterprise with a `read:analytics` API key. For a single day the value is 1 if the user was active in Claude Tag in Slack and 0 if not. In date-range mode, using `starting_date` and `ending_date` (exclusive), those daily values are summed, which gives the number of active days. With `group_by[]=rbac_group_id`, a row shows the total of each member's active days: two members active on the same day add 2. Only users who have linked a Claude account are covered, and deployments without Claude Tag reporting omit the object.